**Q: When does planning for an MCP spec release start, and when can I find out the real deadlines?**

Planning starts 8 months before the target release date and lasts until 6 months before release, when the Core Maintainer review window for SEPs (MCP proposals) opens. These timings come from SEP-3398, the Model Context Protocol (MCP) release cycle proposal accepted on 2026-10-14.

You get the real deadlines at the very start of planning, when the cycle's release managers publish exact milestone dates and cutoff times. The month offsets are planning targets, so rely on the published calendar for precise dates. For a late-September release, planning runs roughly from late January through late March.